Deduplication code takes up half of a review tool at a podcast network. Its author assumed that an impatient producer could pile up five open asks for more Claude budget, and that a settled ask might later reopen.

Neither case occurs with the Spend Limits API for Claude Enterprise organizations. A member's ask is a spend limit increase request, and its `status` is `pending`, `approved` or `denied`. Each member has at most one `pending` request at a time, so a producer who is still waiting for an admin cannot open a second one. The statuses `approved` and `denied` are terminal: a request that reaches either one stays there. The tool can keep a single open slot per member, filled from `GET /v1/organizations/spend_limit_increase_requests` (scope `read:spend_limits`), and stop re-checking any request once it has left `pending`.